**Can Claude skip the thinking at the start but still send progress updates?**

*I saw a `"between_tools"` value and tried it on Claude Opus 5.5, which gave me a 400.*

That error is expected. In the Claude Messages API, `thinking.type` `"between_tools"` is accepted by one model only, Claude Sonnet 5.5, and all the others respond with a 400 error.

On Claude Sonnet 5.5 it does what you describe: there is no up-front thinking, and progress updates come back with text.

```json
{"thinking": {"type": "between_tools"}}
```

Two conditions apply. The effort level, set at `output_config.effort`, has to be `low`, `medium` or `high`, because `xhigh` and `max` return a 400 error with this type. The object also takes no field other than `type`, so leave out `display`.